**Briefing: `zoom-meeting-sdk-unreal` and its place in the Zoom plugin**

*What it is.* The partner-built Zoom plugin in Anthropic's knowledge-work-plugins repository on GitHub helps Claude users choose the right Zoom surface, shape implementations, debug failures and find the right Zoom references. Its `zoom-meeting-sdk-unreal` skill handles one narrow case: the Zoom Meeting SDK in Unreal Engine. The skill applies when an Unreal project embeds Zoom meetings using C++ and Blueprint wrappers, and it also takes in wrapper-to-SDK mapping concerns.

*How it is declared.* The plugin's README lists explicit slash workflows, implemented as skills, such as `/start`, `/setup-zoom-oauth`, `/build-zoom-meeting-app`, `/build-zoom-bot` and `/debug-zoom`. The Unreal skill's metadata carries the line `user-invocable: false`, together with a list of trigger phrases. Four of the five phrases contain the word "unreal": "meeting sdk unreal", "zoom unreal sdk", "unreal zoom wrapper" and "unreal meeting integration". The remaining one, "blueprint zoom sdk", names Blueprint instead of the engine.

*What it offers for operations.* The skill includes `RUNBOOK.md`, a checklist for preflight and debugging that the skill describes as taking 5 minutes. It is the only entry in the skill's operations list. A team with a failing Meeting SDK integration in Unreal Engine therefore has two files in the skill aimed at debugging: the runbook and `troubleshooting/common-issues.md`.